`com.anthropic.models.beta.sessions.events` is the Anthropic Java SDK package that holds both classes used to confirm tool calls in Claude Managed Agents. `BetaManagedAgentsAgentEvaluatedPermission` serves for detection: its `ASK` value shows that a tool call has paused for the client's decision. `BetaManagedAgentsUserToolConfirmationEventParams` serves for the reply: it builds the event that allows or denies the paused call. Both belong to the beta API.

```java
import com.anthropic.models.beta.sessions.events.BetaManagedAgentsAgentEvaluatedPermission;
import com.anthropic.models.beta.sessions.events.BetaManagedAgentsUserToolConfirmationEventParams;
```